Reviewing the permissions generated for a freshly deployed agent, a cloud administrator notices that the model names it is configured with begin with a prefix the policy never mentions. Will the rule cover them?

It will not, according to LEARNINGS.md in Anthropic's archived riv2025-long-horizon-coding-agent-demo. The project's CDK infrastructure code generates an IAM policy called `AgentCoreBedrockInvokePolicy` that uses the pattern `anthropic.*`. Bedrock cross-region inference profiles are named with the pattern `us.anthropic.*`, and the narrower pattern does not match them. The Makefile's `DEFAULT_MODEL`, `us.anthropic.claude-opus-4-6-v1`, carries that `us.` prefix.

The notes say this must be fixed in the CDK stack, in `infrastructure/lib/claude-code-stack.ts`, so that a deployment works without manual patching. Until a fork makes that change, the deployment checklist has the administrator add Bedrock inference profile permissions to the execution role as an inline policy.